`skills/oauth/references/granular-scopes.md` is a file in the Zoom plugin, a partner-built Claude plugin kept at `partner-built/zoom-plugin` in Anthropic's knowledge-work-plugins GitHub repository. Titled "Granular OAuth Scopes", it credits https://developers.zoom.us/docs/integrations/oauth-scopes-granular/ as its origin. Under the Zoom Meeting heading it has a Webinars table with two columns, API Endpoint and Granular Scopes, and each row pairs a Zoom webinar API endpoint with the OAuth scope strings listed for that endpoint.